**A meter-reading sheet straight from the scanner**

Once a month, a property manager's caretaker scans a handwritten sheet of meter readings. The developer of the billing tool wants to test extraction from a shell and expects to paste a huge encoded string into the request.

The Anthropic CLI (`ant`) spares that step. A string starting with `@` in a structured flag value is replaced by the named file's contents, and binary files are base64-encoded automatically. A local PDF therefore drops into a document block:

```sh
ant messages create --model claude-opus-5-6 --max-tokens 1024 \
  --message '{role: user, content: [
    {type: document, source: {type: base64, media_type: application/pdf, data: "@./scan.pdf"}},
    {type: text, text: "List each meter reading."}
  ]}' \
  --transform 'content.#(type=="text").text' -r
```

Two prefixes override the automatic choice: `@data://` forces base64 and `@file://` forces text. The `--transform` path selects the text block, as the first block can be thinking.